**When the gateway team names a cloud provider**

Suppose the team that runs your organization's LLM gateway (the proxy between Claude Code and the model provider) tells you to use Amazon Bedrock, Google Cloud's Agent Platform, Microsoft Foundry, or the Claude Platform on AWS. Claude Code then takes the gateway address from that provider's own variable instead of `ANTHROPIC_BASE_URL`. If no provider was named, or if the gateway verification request came back with JSON, leave this setup alone. The variables are `ANTHROPIC_BEDROCK_BASE_URL` for Bedrock, `ANTHROPIC_VERTEX_BASE_URL` for Agent Platform, `ANTHROPIC_FOUNDRY_BASE_URL` for Foundry, and `ANTHROPIC_AWS_BASE_URL` for Claude Platform on AWS.